The Google Calendar connector has you authenticate directly with your Google account. Claude then accesses only data from the account you connected, and it retrieves the minimum information needed to answer your question. Your existing calendar permissions continue to apply, which means Claude can search only the calendars that you can access yourself.